A veterinary clinic's appointment assistant keeps three near-identical agents: one for daily use, one frozen on a known-good setup, and one for experiments. The maintainer is tired of keeping them in sync.

With Claude Managed Agents (beta), a single agent covers all three cases, because the `agent` parameter of a new session comes in three forms. A plain agent ID string starts the session on the latest agent version. An object with `type: "agent"` pins a chosen version. An object with `type: "agent_with_overrides"` changes parts of the configuration for that one session. In Python, the three values look like this:

```python
latest = agent.id
pinned = {"type": "agent", "id": agent.id, "version": 1}
overridden = {
    "type": "agent_with_overrides",
    "id": agent.id,
    "model": {"id": "claude-sonnet-5-6"},
}

session = client.beta.sessions.create(
    agent=pinned,
    environment_id=environment.id,
)
```

On Amazon Bedrock, most session samples like this one need changes.